For a podcast-editing service, an engineer maintains a catalog of every external URL path that the backend calls, with a note on how data sent there is handled. The service just added an agent that trims audio files on its own servers, and she needs to know which new paths share the same note.

The agent is built on Claude Managed Agents (beta, header `managed-agents-2026-04-01`) with self-hosted workers, processes that claim sessions and run tool calls on your hosts. Its data handling terms apply to three endpoints:

- `/v1/agents`
- `/v1/sessions`
- `/v1/environments`

All three catalog entries get the same text. They are not eligible for zero data retention (ZDR), except for self-hosted Managed Agents under Legacy ZDR. They are not eligible for HIPAA, which holds for all Managed Agents sub-features. She can add that sessions are stateful and that transcripts persist until deleted.